A freelance bookkeeper who uses Cowork hears from a friend, an admin at a larger company, about putting a company's branding on the workspace and choosing who gets which tools. She wonders which of the new features apply to her.

Anthropic's release of February 24, 2026 drew the line by type of feature. All user experience updates for plugins were made available to all Cowork users, so those reached the bookkeeper as well as her friend. Plugins are what turn Claude into specialized agents for a role or department. Company branding, provisioning, and MCP controls were made available to Team and Enterprise admins; Anthropic uses "MCPs" for connectors, which link Claude to tools people already use. The features her friend described, branding and provisioning, belong to that second group.